Midway through a long background job, a sports editor types a question to the newsroom's statistics agent: how many matches have been checked so far? The agent, built on Claude Fable 5, has hundreds left. The developer's workaround has been to halt the run, collect an answer, and restart it.

A send-to-user tool removes the need to halt. It is a client-side tool that lets a long-running, asynchronous agent surface a message the user must see exactly as written, while its turn continues. Three kinds of message suit it: a deliverable such as a generated code snippet or a drafted message, a progress update with specific numbers, and a direct reply to a question asked mid-loop. The editor's question is the third kind. Defining the tool is not enough, since Claude Fable 5 rarely calls it unless the system prompt says to.